**Date-only `as_of` rows in data-consolidate**

The `data-consolidate` skill in Claude for Manufacturing tells Claude what to do when a record's time zone is available neither from the ERP nor from the plant's source-clock row: do not invent a time or a zone. Claude is instead to mark the row's `as_of` timestamp as date-only, flag it, and say which downstream checks that weakens. The skill names two: cross-source correlation in `root-cause-capa` and cross-midnight attribution in `daily-production-report`.